A bakery's order-taking assistant on the Claude API has a prompt paragraph about not promising same-day custom cakes. Reading eval transcripts, the developer sees it make a few replies stiff and finds no case where it visibly helps, so deletion looks free.

Transcripts show what a prompt block makes the model do. They do not show what the block prevents, or what it enables without visible action. A same-day promise that was never made leaves nothing to read. For this reason, eval hill-climbing asks more of a removal proposal from the analyzer subagent, which reads train-split transcripts and suggests each round's change. The proposal names the cases expected to regress along with those expected to recover. Here the stiff replies go on the recover list, and the rush-order cases go on the regress list before the round runs.